An operations engineer at a warehouse wrote code that saves a bookmark to disk after each check of an MCP server. For one kind of event the bookmark always comes back empty, and his code logs it as a failure.

Nothing is broken. In the MCP Events extension, as accepted in SEP-3415 (Final, created 2026-10-05), the bookmark is the `cursor` in the `events/poll` response, and replay is optional per event type. For an event type that does not support replay, the server MAY return `cursor: null`.

His client should accept that value. There is nothing to persist for such a subscription, and every later `events/poll` request is sent with `cursor: null`. The save-and-restore logic remains useful for event types where the server does return a cursor value, which the client stores and passes back on the next poll.